**32 characters: the minimum bearer token length**

Thirty-two characters is the shortest bearer token that the HTTP server of the Managed Agents MCP server accepts, in the version kept in Anthropic's claude-quickstarts repository. A token below that length makes the HTTP server refuse to start. People migrating from the claude-cookbooks version also have to rename the variable that carries the token, since `CMA_MCP_TOKEN` gave way to a new name:

```
old: CMA_MCP_TOKEN
new: MANAGED_AGENTS_MCP_TOKEN
```